To get rid of an environment through the Claude API, send an HTTP `DELETE` request to `/v1/environments/` followed by that environment's ID. What comes back is a short confirmation that the deletion took place. This operation belongs to the beta part of the API and is named Delete Environment, with the full route written as `DELETE /v1/environments/{environment_id}`.